With images and wording approved, a part-time marketing assistant at a garden center wants to know what she will actually see once the posts are lined up for publishing.

Stage 4 of the canva-creator skill's worked example, in Anthropic's small-business plugin, is HubSpot staging. Claude creates a HubSpot campaign with a name, a start date and an end date. For the sample boutique it looks like this:

```
Campaign: "Bloom & Thread — Summer Linen 2026"
Start: Jun 2, 2026 | End: Jul 31, 2026
Campaign ID: 8a72c1f4...
```

Claude then queues the social posts and shows a table with the scheduled time, channel, caption preview and status. The first row reads Jun 2, 10:00 AM ET, Instagram, "Finally, a dress you can wear…", with SCHEDULED status. That table lets the assistant check each post's time and channel against the approved calendar.